# Outbound connections and support data in an Enterprise Admin Console deployment

The Enterprise Admin Console lets administrators manage Claude Desktop for an organization whose prompts and responses go to its own inference provider. Users get a Claude account to sign in and receive settings, so some traffic still reaches Anthropic and its support vendor.

**From the app.** Every time it starts, Claude Desktop calls `api.anthropic.com` to check the user's sign-in and download the configuration that administrators saved. It calls the same host again while running, every 10 minutes by default, to look for configuration changes. Signing in involves `claude.ai`, and the sign-in pages load scripts and browser checks from other required hosts.

**To your own collector.** An OpenTelemetry export goes only to the collector that you configure on the console's **Telemetry & updates** page, and that collector needs an `https://` endpoint.

**To the support vendor.** Data reaches the vendor along three paths, and only the first requires anyone to ask for help:

1. A message that an administrator or user sends to Anthropic support from claude.ai becomes a conversation that both Anthropic and the vendor store. It can include the sender's name, email address, account ID, and role, along with organization details such as name and plan.
2. Anthropic sends the vendor an organization record with details such as the ID, name, plan, creation time, and a count of members and pending invitations. The record goes out when the organization is created and again at some later events, such as an accepted invitation. Anthropic stores this data too.
3. Opening the user menu on claude.ai loads the vendor's chat script, which gives the vendor details such as the person's name, email address, account ID, role, and the organizations that the person belongs to.